**Q: My instinct is to start a Claude Code slash command with nothing but a `description` at the top and add other fields later. Is that what Anthropic suggests?**

It is. The command-development skill in Anthropic's plugin-dev toolkit advises starting the frontmatter (the YAML block at the top of the command's Markdown file) minimal, with just `description`:

```markdown
---
description: Review code for issues
---
```

From there, the skill says to add fields as needed, such as `allowed-tools`, which restricts tool access, and to document arguments with `argument-hint`. A command that runs git might gain `allowed-tools: Bash(git:*)`, and one that takes a path might gain `argument-hint: [file-path]`. Adding frontmatter is step three of the skill's five-step workflow.